The migration plan for a language-learning chatbot on Claude Platform has a tidy sequence: encrypt Claude's stored data with a temporary key in the old Azure account this quarter, then swap in a new key from AWS once the move is finished.

That sequence breaks at the swap. Customer-managed encryption keys (CMEK) let Anthropic encrypt certain data at rest with a key created in the customer's AWS KMS, Google Cloud KMS, or Azure Key Vault, but once a key is attached, it can't be removed or replaced. The team can still rotate the key, audit its use, and remove Anthropic's access, since the key stays under its control. Deleting the old key is no way out either, because Anthropic can't recover the data a deleted key protects. The team therefore picks the key service it means to keep before attaching a key.